**Briefing: Anthropic's Claude Cowork Deployment Guide**

**What was announced.** On April 29, 2026, Anthropic published "Deploying agentic AI across the enterprise with Claude Cowork." The article introduced a guide to rolling out Claude Cowork, Anthropic's desktop agent product, across a business function.

**Scope.** Four subjects define the guide: where a team should start, how to structure its pilot, common use cases, and best practices for driving adoption at scale.

**Contents.** Anthropic lists five items inside the guide:

1. A maturity model for Claude Cowork adoption with five levels, which begins at chat Q&A and ends at department-wide plugins.
2. Advice on choosing a first use case and structuring a pilot evaluation.
3. A roadmap covering six months, for moving from champion teams to deployment across the whole organization.
4. Accounts of how Anthropic's own finance, legal, sales and product teams use Cowork in production.
5. Customer stories from three companies: Thomson Reuters, Zapier and Jamf.

**Where the evidence comes from.** Many of the guide's examples are drawn from Anthropic's own teams and from its customers. Anthropic's position is that the patterns and lessons learned are nonetheless broadly applicable across industries and companies.

**Numbers to keep straight.** The maturity model has five levels, the roadmap runs six months, four internal Anthropic teams are profiled, and three customers are named.